**The Connect button for express admin setup**

**Connect** is the button in Claude's auto-connect setup that starts express admin setup, where an administrator registers a trusted issuer for Enterprise Managed Auth (Team and Enterprise plans) by approving one consent screen. If it's missing, two items in the authorization server metadata need checking. The metadata should list the `ema_issuer:manage` scope in `scopes_supported`. For servers that use Claude's Client ID Metadata Document, `token_endpoint_auth_methods_supported` should also list `none`.